**`BetaManagedAgentsCredential` (Claude API, beta)**

`BetaManagedAgentsCredential` is the object that the Claude API returns from Retrieve a Credential, the beta endpoint at `GET /v1/vaults/{vault_id}/credentials/{credential_id}`. The object represents a credential stored in a vault. Its sensitive fields are never returned in responses, so retrieving a credential is not a way to read those values back out of the vault.